Ingrid's calendar is messy. One client call was called off yesterday, and another has a thread where the customer said they "might need to move it" and nobody replied. She wants her weekly prep to drop dead meetings without losing one that could still happen.

The briefing guide for the weekly-prep-brief skill, in the partner-built Common Room plugin from Anthropic's knowledge-work-plugins repository, separates these two cases. Cancelled meetings are to be excluded silently, so Claude leaves them out of the brief without comment. If a meeting's status is unclear, Claude is to include it with this exact note:

```
[Status unclear — confirm this meeting is still on.]
```

Ingrid's cancelled call would therefore not appear at all, while the uncertain one would stay in her brief with the note prompting her to confirm it.